People adding a board game collection tracker's connector in Claude sign in successfully, and then the server reports that no pending connection exists. The logs show that the web framework issues a fresh, empty session at every login.

The missing item is Claude's request. In the beta flow for signing up with Claude, this request asks the tracker's authorization server for access to the person's account, and the server saves it in the browser session under a random value. An authorization server that resets the session at login has to carry the saved request over to the new session. The last step depends on it, since the server redirects to the request's `redirect_uri` with Claude's `state`. Signing in with Claude is a Beta Service, so its behavior can change.